A sales operations engineer wants an automated participant to sit in on client calls and write up notes with nobody at the keyboard. His company already embeds Zoom meetings in its own app through the Zoom Meeting SDK, so he wonders whether the same kit can carry the notetaker.

It cannot, according to the AI Companion reference in the meeting-sdk skill of the Zoom plugin, a partner-built Claude plugin in the anthropics/knowledge-work-plugins repository. The reference lists "No bot support" among its limitations and gives the reason: the Meeting SDK is for human use only. Bots and AI notetakers are both ruled out by name.

For bot or automated AI processing, the reference points to RTMS, which also provides real-time transcript access. The engineer keeps the Meeting SDK for the meetings that people join through his app and builds the automated notetaker on RTMS.